Three conditions make up the sample pull request (PR) checklist that ships with a Claude Managed Agents example in Anthropic's Terraform provider repository. First, this command has to be green when run locally:

```sh
pnpm lint && pnpm test
```

Second, any new behaviour needs a test that would fail if the change were absent. Third, the PR description has to say "why, not just what." These items appear under the heading "PR checklist" in a file named `CHECKLIST.md`, kept in the `backend-conventions` folder of the `coding-agent` example. Its full path in anthropics/terraform-provider-anthropic on GitHub is `examples/managed-agents/coding-agent/backend-conventions/CHECKLIST.md`.